While reusing signing code from an older project, a contractor notices that it fills the audience field of its token with the address where tokens are requested. He is adapting the code so that a build agent can reach a Model Context Protocol (MCP) server, and he wonders whether that address is still the right value.

It is not. In a JWT assertion (a JSON Web Token that the client signs to prove its identity) for the MCP OAuth Client Credentials extension, the `aud` claim holds the authorization server's issuer identifier. That identifier is the `issuer` value from the authorization server's metadata, and it is the only value in the claim. RFC 7523 permitted the token endpoint URL as the audience, but RFC 10070 disallows it. The contractor replaces the token endpoint URL with the issuer and adds nothing beside it.